# Troubleshooting: Claude Desktop on 3P uses a different Amazon Bedrock credential than expected

**Symptom.** A team piloted Claude Desktop on 3P with an Amazon Bedrock bearer token (`inferenceBedrockBearerToken`). Later, IT added a named profile (`inferenceBedrockProfile`) to the same configuration. The app now authenticates with the profile, even on devices meant to keep using the token.

**Cause.** With several credentials configured, the app takes the first one present in a fixed order:

1. Identity provider sign-in
2. In-app AWS sign-in
3. Named profile
4. Credential helper
5. Bearer token

The named profile ranks third and the bearer token last, so the profile wins.

**Fix.** Set `inferenceCredentialKind` explicitly, which removes the ambiguity. Then check that the chosen credential suits the devices.

* *Keeping the named profile.* It is meant for developers who already use the AWS CLI, and it gives per-user CloudTrail identity. Each device must have AWS CLI v2 and a pushed `~/.aws/config`, a file that IT can distribute directly. When the session expires, the app runs `aws sso login` on the user's behalf.
* *Keeping the bearer token.* It needs nothing installed on the device and is the simplest start for a proof of concept or single team. Because it is a shared, long-lived secret in the managed profile, CloudTrail cannot tell users apart, and it is not recommended for broad rollout.
* *Using a token without storing it in the profile.* Where a long-lived key in the managed profile isn't acceptable, point `inferenceCredentialHelper` at an executable that prints an Amazon Bedrock bearer token to stdout at runtime. The helper outranks the bearer token key but still loses to a named profile when `inferenceCredentialKind` is unset.